**I've been treating `anthropic-version` as mandatory when I call the Claude API's `/v1/organizations/me`. Is it, and which value does the documented example use?**

For Get Current Organization (`GET /v1/organizations/me`, a beta endpoint in the Claude API reference), `anthropic-version` is listed as an optional header whose value is a string. The reference's example request does include it, set to `2026-10-21`:

```bash
curl https://api.anthropic.com/v1/organizations/me \
    -H 'anthropic-version: 2026-10-21' \
    -H "Authorization: Bearer $ANTHROPIC_API_KEY"
```

If you want your request to mirror the documented one, send `anthropic-version: 2026-10-21`. The other header in that example, `Authorization`, carries the API key, and that key determines which organization's information the endpoint returns.